**Cache-preserving forms of top-level changes**

Tool-definition, system-prompt and `effort` changes on the Claude API each have a cache-preserving form: move the change out of the top-level request into a system message inside `messages[]`, after the cached prefix. Availability differs for each.

- Tools: `tool_addition` / `tool_removal` blocks, behind beta `mid-conversation-tool-changes-2026-07-01` or `inline-tools-2026-09-15`.
- System prompt: a system message, with no beta header.
- Effort: `output_config` in a system message, behind beta `mid-conversation-output-config-2026-07-01`.

Claude Opus 5.6 supports all three; Claude Opus 4.8 supports only the first two.

```json
{"role": "system", "content": "..."}
```